Messages API tracing with OpenTelemetry, the vendor-neutral standard for traces and spans, is available on every platform that supports Claude's OpenTelemetry feature. There are seven. Three are AWS offerings: Claude Platform on AWS, Amazon Bedrock and Amazon Bedrock (bedrock-runtime). Two are Google Cloud offerings: Claude Models on Google Cloud (Anthropic managed) and Claude Models on Google Cloud (Google managed). The other two are the Claude API and Microsoft Foundry. All models are covered on each platform.